**Questions and answers on the discover-brand skill**

*What does discover-brand do?*
It is a skill in Brand Voice, Tribe AI's plugin for Claude Cowork, and it orchestrates autonomous discovery of brand materials across enterprise platforms. The skill coordinates the discover-brand agent, which searches whatever is connected among Notion, Confluence, Google Drive, Box, Microsoft 365/SharePoint, Figma, Gong, Granola and Slack, triages the sources and produces a structured discovery report with open questions.

*Are all nine platforms treated alike?*
They are not. Five are classed as document platforms, the home of brand guidelines, style guides, templates and decks: Notion, Confluence, Google Drive, Box and Microsoft 365 (SharePoint/OneDrive). The remaining four, Slack, Gong, Granola and Figma, are supplementary platforms, which the skill regards as valuable for patterns but not as places where brand documents are stored.

*Can a team run discovery with only Slack and Gong connected?*
The skill does not allow it. When no document platform is connected, Claude is instructed to stop and ask for at least one of Google Drive, SharePoint, Notion, Confluence or Box. The message to the user says, "Brand guidelines and style guides almost always live on one of these." It describes Gong, Granola and Slack transcripts as "valuable supplements but unlikely to contain formal brand documents."

*When are brand voice guidelines saved, and where?*
Saving is the last of the stages described in the skill's orientation message. The guidelines are saved to `.claude/brand-voice-guidelines.md` in the user's working folder once the user approves them, and that message says nothing is written until that step.